While auditing his team's Claude Code permissions, a DevOps lead on macOS asks whether a forbidden command could slip through when prefixed with `sudo`, and whether approving all file searches also approves deletions.

Claude Code 2.1.113 tightened Bash permission rules in three ways. Deny rules, which block commands, now match commands wrapped in `env`, `sudo`, `watch`, `ionice`, `setsid` and similar exec wrappers. An allow rule of `Bash(find:*)` no longer auto-approves `find -exec` or `find -delete`. On macOS, `/private/{etc,var,tmp,home}` paths are treated as dangerous removal targets under `Bash(rm:*)` allow rules.

On that version or later, his deny rules still catch a wrapped command, and his broad `find` rule leaves the executing and deleting forms without automatic approval. The `/private` protection is specific to macOS.